**I want to start calling the Tunnels API on the Claude platform. Is it stable enough that I can just build against it and forget about it?**

No. The Tunnels API is in research preview, and Anthropic states that it may change without a deprecation period. An endpoint or behavior you rely on could change with no transition period in which the old version keeps working. The API also requires an opt-in: every request to it needs the beta header shown below. That requirement applies to all of its endpoints, whether you are creating a tunnel, listing tunnels, handling a tunnel token or managing tunnel certificates.

```
anthropic-beta: mcp-tunnels-2026-06-22
```